**CRC OpenAPI document and base URL**

The OpenAPI JSON at https://developers.zoom.us/api-hub/crc/methods/endpoints.json is the canonical definition of the endpoints in the Zoom Conference Room Connector (CRC) API, according to the CRC reference in the Zoom plugin for Claude (part of Anthropic's knowledge-work-plugins repository). The same reference gives the base URL for the API:

```
https://api.zoom.us/v2
```

Endpoint paths in the reference, such as `/crc/managed_rooms`, are listed without this base.